An office manager named Devin likes that his company's AI assistant can send emails and create calendar events, but he worries about it acting without anyone noticing. Those actions are tools from Model Context Protocol (MCP) servers, and the model decides when to call them. For trust and safety, the application hosting the assistant can give users control in several ways, such as:

- Showing available tools in the UI, so a user decides whether a tool is available in a specific interaction.
- Approval dialogs for individual tool executions, for example before `sendEmail` runs.
- Permission settings that pre-approve certain safe operations.
- Activity logs that show all tool executions with their results.

These are mechanisms the application can implement, so Devin should ask the team that builds the assistant which ones it offers.